**Q: We build our own product on a vendor's model. I assume the vendor's terms limit what we can sell to our customers, not just how we use it internally. Is that how vendor-ai-review sees it?**

Yes. The `vendor-ai-review` skill in Anthropic's claude-for-legal repository says that "builder context adds a layer." A builder, in this sense, is a company using a vendor's model as a foundation. For such a company, the vendor's terms also govern what it can offer its own customers, and the skill notes that some terms prohibit certain downstream uses. The instruction that follows is to check the vendor's use restrictions against the product roadmap, not just against current internal workflows. Planned offerings get tested as well as today's usage.